When a Go program needs an organization's artifact activity, the Anthropic Go SDK (anthropic-sdk-go) pages through `anthropic.BetaAnalyticsArtifactActivity` items from GET /v1/organizations/analytics/artifacts. Skill activity follows the same pattern, with `anthropic.BetaAnalyticsSkillActivity` items from GET /v1/organizations/analytics/skills. The beta methods behind these requests are `Artifacts.List` and `Skills.List` on `client.Beta.Organization.Analytics`.

```go
// client is the SDK client and ctx is a context.Context.
// artifactQuery is an anthropic.BetaOrganizationAnalyticsArtifactListParams value.
artifacts, err := client.Beta.Organization.Analytics.Artifacts.List(ctx, artifactQuery)

// skillQuery is an anthropic.BetaOrganizationAnalyticsSkillListParams value.
skills, err := client.Beta.Organization.Analytics.Skills.List(ctx, skillQuery)
```